**Removing a memory from a Bedrock memory store in Go**

A single memory is removed from a Bedrock memory store with a DELETE request to `/v1/memory_stores/{memory_store_id}/memories/{memory_id}`. Go code built on anthropic-sdk-go sends it through the beta method `client.Beta.Bedrock.MemoryStores.Memories.Delete`, passing the memory's ID after `ctx` and then an `anthropic.BetaBedrockMemoryStoreMemoryDeleteParams`. The response type is `*anthropic.BetaManagedAgentsDeletedMemory`, which differs from the `*anthropic.BetaManagedAgentsMemory` returned when a memory is created, fetched or updated.

```go
// params is an anthropic.BetaBedrockMemoryStoreMemoryDeleteParams
deleted, err := client.Beta.Bedrock.MemoryStores.Memories.Delete(ctx, memoryID, params)
```